To find the last Final revision of the Model Context Protocol specification that included a removed feature, start at the deprecated registry, MCP's single page tracking deprecations. The feature's row sits in the Removed section and points to a changelog entry filed under "Removed"; that entry links the deprecation SEP and the last Final revision with the feature. The draft prose and `schema/draft/schema.ts` (if it was defined there) no longer contain it. This paper trail is prescribed by the removal procedure of SEP-2596, created 2026-04-17.